**Q: I thought `/verify` in Claude Code was a shortcut for running my test suite and type checker. A teammate says it isn't. And how is it different from `/run`?**

Your teammate is right. `/verify` is a bundled skill, one of the prompt-based skills included with Claude Code, and it builds and runs your app to confirm that a code change does what it should. It does that without falling back to tests or type checks.

`/run` is also a bundled skill. It launches and drives your app so you can see a change working. Both work against the running app instead of tests alone: reach for `/run` to see the change in action, and for `/verify` to confirm that the change does what was intended.